**Which restrictive values your user file or `--settings` can enforce**

Some exceptions to managed precedence in Claude Code count from two places: your user file, `~/.claude/settings.json`, and the `--settings` command line flag. If your organization's managed settings disable the filesystem sandbox with `true`, either place can answer with `sandbox.filesystem.disabled` set to `false`, on Claude Code v2.1.359 or later. Against a managed `false`, either place can also enforce `true` for `autoMode.classifyAllShell`, for `sandbox.network.strictAllowlist`, and, from v2.1.319 onward, for `permissions.denyInsteadOfPrompting`.